More than 90% of engineers at one cloud security company work with Claude Code daily, according to a customer story published by Anthropic. The same story reports that merged pull requests rose 1.5x after the adoption of AI coding tools, a measurement that covers the company's top 100 contributors rather than every engineer. Both numbers describe Wiz, whose Data Security Posture Management team also used Claude Code to migrate a Python PDF library to Go.